**Q: I believe the Anthropic Sandbox Runtime simply blocks a host that none of my rules mention, unless I give it some way to ask. Is that so?**

A: That's right. Without a callback, such a destination is denied. The way to ask is the optional second argument to `SandboxManager.initialize`, a `SandboxAskCallback` that receives `{ host, port }`:

```typescript
await SandboxManager.initialize(config, async ({ host, port }) => {
  if (await userApproves(host, port)) return true
  return false
})
```

Here `userApproves` stands for your own approval logic. The Anthropic Sandbox Runtime consults the callback only for a destination that `network.deniedDomains`, `network.allowedDomains` and any per-command allow list all left undecided. When `network.strictAllowlist` is in force, the callback is never asked.